Every position in a portfolio saved to the analytics platform has to be one the advisor supplied. A portfolio assembled from other holdings may not be saved, and Claude may not pick a proxy itself to stand in for a position that failed to resolve. This limit applies when Claude prepares a client review document under `/pre-meeting`, a skill in the Claude for Financial Advisors plugin that Anthropic provides for Claude Cowork.